**Q: Do I have to set up our internal case-tracking system separately for every Claude product, or is there a shared definition somewhere?**

You define it once. The **Connectors** setting in Claude for Government, on the admin portal's **Config** page under **Integrations**, is where administrators create connectors, the links that let Claude reach your agency's systems. After defining a connector, you pick which products it is applied to, so one definition can serve several products or just one. The setting is available for all products. Nothing comes preconfigured on this card: the default is no connectors, so the one for your case-tracking system exists only after an administrator adds it.